Two colleagues at a wedding-planning app disagree. One says an "outbound-only" link cannot possibly let Claude call their private vendor-directory MCP (Model Context Protocol) server, and he has drafted an inbound firewall rule just in case.

The rule is unnecessary with MCP tunnels on Claude Platform, which are in research preview and require an access request. "Outbound-only" describes the connection, not the requests carried over it, and the two point opposite ways.

The connection starts inside: cloudflared, the tunnel connector, dials out to the tunnel edge, a set of Cloudflare servers. The firewall sees only egress on port 7844, and no inbound port is opened.

The requests start outside: once that connection is established, MCP requests travel over it from Anthropic toward the company's network. They pass through cloudflared to the proxy, Anthropic's routing container, and on to the vendor-directory server.